The Connectors API is a beta part of the Claude API that includes the Get Connector endpoint (`GET /v1/organizations/connectors/{connector_id}`), which reads a remote MCP server that an organization has added. Only Claude Enterprise organizations have access to it. Two kinds of organization are named as excluded: Claude Platform (Claude Console) organizations, and organizations with HIPAA readiness enabled. A Claude Enterprise organization therefore qualifies only if HIPAA readiness is not turned on.